`mcp.private_hostnames` is the setting in self-hosted Claude Managed Agents that lets the server reach a Model Context Protocol (MCP) hostname at a private address. Use it when the name resolves to an address in `10.0.0.0/8`, `172.16.0.0/12`, or `192.168.0.0/16`. The hostname goes in this list without a port, and it also goes in `mcp.allowed_hostnames`. Apply the change after editing the settings file.

```yaml
mcp:
  allowed_hostnames:
    - mcp.internal.example.com
  private_hostnames:
    - mcp.internal.example.com
```